A bicycle shop gives mechanics a tablet assistant loaded with a thick service manual. They ask something, work on a bike for half an hour, then ask again. The developer wrote a timer that fires dummy requests every few minutes in the hope of keeping the stored manual available.

Claude API prompt caching offers a direct setting. A cache entry's time-to-live (TTL), meaning its lifetime, defaults to 5 minutes. Adding `ttl: "1h"` inside `cache_control` requests a 1-hour TTL, which covers a half-hour gap.

In the TypeScript SDK, with `serviceManual` holding the text:

```typescript
const response = await client.messages.create({
  model: "claude-opus-5-6",
  max_tokens: 16000,
  system: [
    {
      type: "text",
      text: serviceManual,
      cache_control: { type: "ephemeral", ttl: "1h" }, // 1 hour TTL
    },
  ],
  messages: [{ role: "user", content: "How do I bleed these brakes?" }],
});
```

The `type` stays `"ephemeral"`; only the `ttl` field is added.